Someone building a request to look up a single group through the Claude API has two listed headers to consider. One is a string that is not marked optional and takes a value such as `2026-10-21`; that is `anthropic-version`. The other is an optional string named `x-api-key`. This pair makes up the header list for Get Compliance Group, the endpoint at `GET /v1/compliance/groups/{group_id}`.